**Git worktrees as the unit of isolation in Claude Code**

Two Claude Code sessions that edit the same files can get in each other's way. Git offers a way out through the worktree, a separate working directory that has its own files and its own branch while sharing repository history and the remote with the main checkout. When each session runs in a worktree of its own, each one edits a separate copy of the files. One session can build a feature while a second fixes a bug, and their changes don't collide.

The command-line entry point is the `--worktree` flag, which can be shortened to `-w`. Given a name, it creates the worktree and launches Claude inside it:

```bash
claude --worktree feature-auth
```

With default behavior, this command produces the directory `.claude/worktrees/feature-auth/` at the root of the repository and a new branch called `worktree-feature-auth`. The general pattern is `.claude/worktrees/<name>/` for the directory and `worktree-<name>` for the branch.

Worktrees belong to a family of parallelism tools in Claude Code, and each member solves a different problem. Worktrees keep file edits apart. Subagents divide work within a single session. Cross-session messaging gives Claude a way to hand findings from one worktree session to another. These tools are not mutually exclusive: subagents and worktrees can be used together.

Git is the default mechanism, but it isn't the only one that works. A team on another version control system can configure hooks that replace the git logic Claude Code would otherwise run. The desktop app has its own instructions for running a session in a worktree.